With the Checkatrade plugin, Claude answers a request for a UK tradesperson with a ranked set of local results. The results carry star ratings, review counts, Checkatrade badges, contact numbers and direct links to the tradespeople's profiles. That information is there so the user can compare the trades on offer and then get in touch with one.